**The scope of `user.interrupt`: runs versus scripts**

`user.interrupt` stops a running Claude Managed Agents (beta) agent, but it treats two kinds of ongoing work differently. Open workflow runs aren't ended by it, not even one of them. Scripts are another matter. In a session with async tools, the agent invokes its tools from scripts that it writes, and the interrupt ends the unfinished scripts on the threads it reaches. The tool calls belonging to those scripts are closed as well.